Deciding which matters more, the current model or fast mode, became necessary on November 30, 2026 for applications that used both together on Claude Opus 4.8. If fast mode matters more, the application moves to Claude Opus 5.5 and retains `speed: "fast"`. If staying put matters more, requests to `claude-opus-4-8` drop `speed`, since that model was not withdrawn. Sending the old combination unchanged produces an error. The change behind this was Anthropic's removal of fast mode for Claude Opus 4.8.